A quality engineer named Tomás has inherited several servers from a colleague who left. He does not know what each one exposes, and one of the automated checks has started failing. He wants to look around, set up proper tests, and find out why the failure happens.

The MCPJam connector for Claude handles each step of that sequence. Once Claude is connected to his MCPJam project, it can browse the saved MCP servers and inspect their tools, which shows him what he inherited. It can then create and manage evaluation suites, launch evaluation runs, and investigate failures through results and traces. Tomás can ask Claude to show a server's tools first, build a suite next, start a run, and finally read the traces of whatever failed. Each run uses his organization's MCPJam credits or configured provider keys.